Every time the festival coordinator edits the vendor schedule in a Claude project, the events team's intranet link to it breaks. The schedule is plainly still there, but the fetch returns a 404:

```text
No file is found with the provided id.
```

This is the body that the Claude Compliance API sends for a `claude_proj_file_...` ID. Each save assigns such a file a new ID, so an ID captured before the latest save usually fails even though the file remains. Marking the schedule as deleted would be a mistake.

The fix is to look up the current ID from the project's attachments:

```text
GET /v1/compliance/apps/projects/{project_id}/attachments
x-api-key: sk-ant-api01-...
```

The intranet should keep the project ID and list attachments when a stored file ID stops working. Use a Compliance Access Key with `read:compliance_user_data` for this call.